Active, Legacy, Deprecated and Retired are the four lifecycle states Anthropic assigns to Claude models. An Active model is fully supported and recommended for use. A Legacy model will receive no further updates and might be deprecated in the future. A Deprecated model keeps functioning but is no longer recommended, and Anthropic gives it a recommended replacement and a retirement date. A Retired model is unavailable, so any request sent to it fails.